**Q: I've traded Indonesian shares for years and I mostly watch what the brokers are doing. Can Claude get at that kind of information through Invezgo?**

Broker data is one of the groups of market data that the Invezgo connector brings to Claude for the Indonesia Stock Exchange (IDX). Its Claude marketplace listing names five items: broker summary, which it also labels with the Indonesian term bandarmologi; broker accumulation and distribution; broker inventory; broker stalker; and money-flow Sankey diagrams, a type of chart that shows flows. One of the listing's example prompts draws on this data: "Which brokers accumulated TLKM over the last month?"